A music school's lesson-scheduling agent still checks the teacher calendar repeatedly per request, although its developer stripped the old double-checking language from the system prompt after upgrading to a newer Claude model. Then she opens the description of the calendar tool. It says to "verify twice" before reporting a free slot.

The audit stopped too early. Outdated patterns tend to appear in tool descriptions and skills as well as in prompts, and both are worth auditing for the model now in use.

She should look there for the same over-specific text written to compensate for an older model: "verify twice," "be maximally thorough," a mandatory step-by-step procedure, or a hand-rolled reasoning scratchpad. A newer model follows such instructions to the letter, adding paid tool rounds and writing with no accuracy gain. Claude Code's `/claude-api prompt-audit` command reads a project's prompts and request code; add tool descriptions and skills to the review.